**Q: On a `user.message` event from my Managed Agents session, is `processed_at` the time I sent the message? Sometimes I can't find a value there.**

It marks a different moment: when the agent finished processing the message. The field is a date-time string that is both optional and nullable, so your code should handle it being absent or `null`.

In the Claude API's beta Managed Agents sessions, a `user.message` event (`BetaManagedAgentsUserMessageEvent`) is a user message in the session conversation. Besides `type` and `processed_at`, it has an `id`, the event's unique identifier, and `content`, an array of the blocks that make up the message. Those blocks can be text, image, document or redacted blocks.